After a DevOps engineer named Grace edits the commands that prepare her team's environment, every Slack request to Claude in their channel fails. Teammates keep opening new threads and keep seeing "Session failed to start: the environment's setup script exited with an error."

Retrying alone won't help here. In Claude Tag, sessions run on the environment that the scope uses, a scope being a level such as a channel or its workspace. Every session in that scope runs the same setup script at start, so a script that exits with an error stops each of them before work begins. Grace works out which environment the scope uses, opens its environment settings, and fixes the setup script. Then she or a teammate mentions Claude in the thread where the failure appeared to retry.